To confirm that incoming notifications about its agents are authentic, a ticket-resale site's developer has started writing signature-checking code by hand, then decoding the JSON body into arrays.

The Claude PHP SDK already verifies Claude Managed Agents webhooks. `$client->beta->webhooks->unwrap()` takes the raw request body and the request headers, checks the signature against `ANTHROPIC_WEBHOOK_SIGNING_KEY`, and returns the typed event. If verification does not succeed, it throws `Anthropic\Core\Exceptions\WebhookException`.

```php
use Anthropic\Core\Exceptions\WebhookException;

try {
    $event = $client->beta->webhooks->unwrap(
        file_get_contents('php://input'),
        getallheaders(),
    );
} catch (WebhookException $e) {
    http_response_code(400);
    exit;
}
```

The body comes from `file_get_contents('php://input')` and the headers from `getallheaders()`. This single beta call replaces both of the hand-written steps, the signature check and the parsing, and the handler acts on `$event` only when no exception was thrown.